Go developers who want Claude's tool-use turns delivered as events pick a different constructor. The tool runner, a beta helper that runs tools and continues the conversation for you, is otherwise made with `NewToolRunner`. For event streams you call `client.Beta.Messages.NewToolRunnerStreaming` instead and range over `runner.AllStreaming(ctx)`. Every value from that outer range holds the events of a single API call, which a second range reads:

```go
for events, err := range runner.AllStreaming(ctx) {
	if err != nil {
		log.Fatal(err)
	}
	for event, err := range events {
		if err != nil {
			log.Fatal(err)
		}
		fmt.Println(event)
	}
}
```